**One prompt or three for the narrative, matrix and flowchart in Claude Cowork?**

*I always figured smaller requests were safer, so I was going to ask for the SOX narrative, then the matrix, then the flowchart, each on its own. Any reason not to?*

There is a good reason to combine them. When you name the process narrative, the risk and control matrix and the flowchart in a single Claude Cowork prompt, the three documents stay consistent with each other. The same step number then means the same thing in every file, so step 4 in the narrative is also step 4 in the matrix and in the flowchart. Ask for these related outputs together.